`items.multiagent.multiagent_20261001.workflows.enabled` is a nested block in the Anthropic Terraform provider's `anthropic_beta_agents` data source, under the `workflows` setting that says whether an agent can start workflow runs. Two read-only attributes are defined there:

```text
items.multiagent.multiagent_20261001.workflows.enabled
  inline_agents (Attributes)
  predefined_agents (Attributes List)
```

`inline_agents` reports whether a workflow run's plan can define inline agents, which are not saved. `predefined_agents` contains the saved agents that a run's plan can use, each resolved to a specific version.